A core-facility manager hears from several researchers that signing in to the Claude Science desktop app gets as far as claude.ai and goes no further. She needs a list of causes to check.

There are four. Access to the app may have ended for the plan: the app has closed, on December 16, 2026 (January 8, 2027 for Enterprise), and Claude Science is now in Claude. The account may be one that can't use the desktop app. The redirect from the browser may have been unable to return, and in a browser tab or the Windows app the remedy is **Paste code instead** on the sign-in screen. Finally, a Team or Enterprise organization may not have enabled Claude Science yet. Where access has ended, saved work isn't deleted and can be added to Claude at claude.ai/move-claude-science.